Claude Platform on AWS is one of two platforms where the Compliance API is called with the platform's credentials instead of a key. The other is Claude Models on Google Cloud (Anthropic managed). On these two, the key types used elsewhere for `/v1/compliance/*`, the Compliance Access Key (`sk-ant-api01-...`) and the Admin API key (`sk-ant-admin01-...`), are not the way to authenticate.